Kenji moved a payment sandbox key onto the machine that runs his team's proxy, and his manager asked whether Anthropic could ever see it now.

With the self-hosted Agent Proxy, a secret from the proxy's secrets file isn't sent to Anthropic, and neither is a Google Cloud ID token that the proxy creates. There are three exceptions:

- The entry's `allowed_hosts` includes an Anthropic host.
- A service repeats the value in a response to the session.
- A call that uses the proxy's cloud identity returns it to the session.

The last two matter because what the session reads can reach Anthropic, such as in its transcript. Kenji's sandbox has a debug endpoint that echoes request headers, so a session calling it would read the key. He checks the entry's `allowed_hosts` for Anthropic hosts and keeps sessions away from that endpoint.